Command-line flags and environment variables can set some Claude Code settings, acting as another override layer in addition to the managed, user, project and local settings scopes. This applies to some settings, not all of them. When a setting doesn't seem to apply, the value you set is usually being overridden by another scope or by an environment variable.